**Design record: automated pull request review with Claude Opus 5**

**Context.** Developers want feedback soon after opening a pull request, and the team also wants deeper scrutiny before a release. Token cost is a constraint.

**Decision 1: review twice.** A fast review runs at a lower effort setting (effort controls how much the model thinks) when the pull request opens. A more thorough review runs later. This is workable because the accuracy of Claude Opus 5's code review holds up at lower effort.

**Decision 2: finding and filtering are separate steps.** The review prompt asks Claude Opus 5 to report everything it finds. A second pass decides which findings are posted. Claude Opus 5 reviews with high precision and recall, meaning that it catches real bugs at a high rate per pass and that its additional findings are mostly genuine rather than false positives.

*Rejected alternative.* An early draft of the review prompt said "be conservative." Claude Opus 5 might take that wording literally and report fewer issues, which would keep them from ever reaching the filter. "Only report high-severity issues" carries the same risk and was also left out.

**Decision 3: proposed fixes use a capped team.** When a finding needs a patch, one subagent (an agent that receives delegated work) writes it and another checks it. Claude Opus 5 coordinates subagent teams well, this writer-verifier arrangement is effective with it, and cases of agents overwriting each other's work are few. Because this workload is cost-sensitive, delegation is capped.

**Follow-up.** The effort level for each review stage is chosen from the team's own evals.